A missed estimated-tax payment brings penalty and interest, which Claude is instructed to flag but never to estimate when working in Anthropic's Small Business plugin; those figures are left for the accountant. The overdue date gets named, and the catch-up is displayed separately from the upcoming payment. Once all quarters have gone by, what is owed falls due with the tax return. These instructions are written into the tax-season-organizer skill.